**Q: What can go inside a model hint in MCP sampling? I'd love to add my own keys alongside the name.**

In Model Context Protocol (MCP) version 2026-07-28, a `ModelHint` is an entry in the `hints` array of `ModelPreferences`, which a server sends with `sampling/createMessage`. It declares exactly one field:

```ts
interface ModelHint {
  name?: string;
}
```

`name` is an optional string that hints at a model name. Any other key is currently left unspecified by the spec, and interpreting it is up to the client. A custom key therefore has no protocol-defined meaning, and its effect depends on the client that receives it. `ModelHint` is deprecated as of protocol version 2026-07-28 (SEP-2577) and remains in the specification for at least twelve months.